**Image input in Claude Code**

Image input lets Claude Code, Anthropic's AI coding agent, look at visual material such as error dialogs, UI mockups, whiteboard photos and Figma exports. There are two ways to supply an image in the terminal: drag a screenshot straight in, or paste it from the clipboard with Ctrl+V. Mac users should note that the shortcut stays Ctrl+V on macOS; Cmd+V is not the key for this. Once the image is in the prompt, a short question such as "what's wrong here?" is enough.